**Q: Two small annoyances in Claude Code: I work over SSH and would rather skip the clipboard when copying, and starting a plan feels like two steps. Are there shortcuts?**

Claude Code 2.1.72 added one for each. Inside `/copy`, pressing the `w` key writes the focused selection directly to a file. This bypasses the clipboard, which the changelog calls useful over SSH.

For planning, `/plan` gained an optional description argument. When you supply a description, Claude Code enters plan mode and starts immediately:

```
/plan fix the auth bug
```

The description isn't required, since the argument is optional.